A seven-day query for Claude spend can come back with rows for only five days. The beta Usage and Cost Analytics API sends nothing for a period that had no usage or cost, and the latest period may be absent because its data hasn't arrived yet. The days are UTC days, so their edges may differ from local midnight. These periods are time buckets, chosen with `time_bucket_width`: `1d` for a day, `1h` for an hour, `1m` for a minute.